When a product manager arrives with a story already in mind about what users want, a research synthesis can be bent to fit that story. The guidance against this is stated directly: "Do not force findings into a predetermined narrative." The data should be allowed to speak instead. This instruction to Claude comes from the tips of synthesize-research, a skill in the product-management plugin that Anthropic keeps in its anthropics/knowledge-work-plugins repository on GitHub.